Intent signals, company headcount, offices, company filings and community messages each have a matching tool in one Claude marketplace connector. The tool names are `query_intent_signals`, `get_company_headcount`, `search_offices`, `query_company_filings`, `community_messages_sentiment` and `search_community_messages`. They are part of the Onfire connector for Claude, listed under the summary "GTM intelligence, prospecting, and buying signals."